**The tool that a deny rule can't always remove**

Denying a tool by its bare name, with no pattern attached, takes it out of Claude's context in Claude Code, and this works for all tools but one. While at least one other tool is still present, the exempt tool survives a deny rule. An ask rule aimed at it has no prompting effect either, so no confirmation appears. That tool is `EndConversation`.